A maintainer of an open-source mapping library has firm opinions about reviews. Some problems are serious and others are minor, one folder isn't worth reviewing at all, and the project has a few checks of its own. He would like a review in Claude Code to reflect those priorities.

The place to write them is the root REVIEW.md file on the repository's default branch. Anthropic's changelog entry of Nov 30, 2026 says that local code reviews in Claude Code now follow three kinds of instruction from that file:

- severity guidance, which addresses how serious findings are
- skipped paths, which are the parts of the repository to leave out
- extra checks that the team added

The stated purpose is that reviews check for what the team cares about. The maintainer's three concerns each match one of these kinds of instruction.